Data protection response timelines are amended often and new state laws bring their own clocks, according to Anthropic's claude-for-legal privacy-legal plugin, so effective dates must be noted when working out a deadline for a data subject request. Claude is asked to find the deadline now in force for the right invoked and the jurisdictions that apply, plus any extension, its length and the notice owed to the data subject. The clock's trigger defaults to receipt and is checked regime by regime, with pinpoint citations to the controlling statute or regulation. These instructions come from the plugin's dsar-response skill.